An e-commerce merchandiser ran a new button color past a very large number of shoppers. The test says the tiny improvement is probably not luck, yet she doubts that it is worth asking engineers to roll out. She is facing two separate questions, and the statistical-analysis skill in Anthropic's Data Analyst plugin gives Claude a name for each. Statistical significance means that the difference is unlikely to be due to chance. Practical significance means that the difference is large enough to matter for business decisions. The skill notes that a difference can be statistically significant but practically meaningless, and that this is common with large samples. Her test fits that warning: it has settled the first question, while the second depends on how big the improvement is and what it amounts to for the business.